After someone edited a policy in a subtitle-translation studio's key management service, the encryption key the studio uses with Claude was refused for hours before anyone noticed. The studio wants to be told next time, and told again when the key works.

Organization webhooks, in beta on the Claude API, send both signals. With an Admin API key in `ANTHROPIC_API_KEY`, the Python SDK creates the endpoint:

```python
client = anthropic.Anthropic()

endpoint = client.beta.organization.webhooks.create(
    url="https://example.com/anthropic-webhooks",
    name="Key health",
    enabled_events=[
        "external_key.failed",
        "external_key.recovered",
    ],
)

print(endpoint.id)
```

The URL must use HTTPS on port 443 with a public domain name. The response contains the new endpoint's fields, including `id`, plus `signing_secret`. That secret verifies deliveries and appears only on creation or replacement, so it should be stored securely. Events can be lost, so the studio should also validate its keys regularly.